**Design note: dependencies and upgrade policy for an AWS-based TypeScript service**

*Context.* Our TypeScript service will call Claude, and we need to record the AWS client options along with rules for upgrading the Anthropic TypeScript SDK, `@anthropic-ai/sdk`.

*AWS clients.* Amazon Bedrock support comes from `npm install @anthropic-ai/bedrock-sdk`. That package holds two clients, matched to endpoints. Traffic to `bedrock-mantle` goes through `AnthropicBedrockMantle`, and calls to the `InvokeModel` API on `bedrock-runtime` go through `AnthropicBedrock`. Claude Platform on AWS is installed separately with `npm install @anthropic-ai/aws-sdk`. Its `AnthropicAws` client is available in beta and gets its workspace ID from a `workspaceId` constructor argument or from the `ANTHROPIC_AWS_WORKSPACE_ID` environment variable.

*Minor upgrades.* `@anthropic-ai/sdk` generally follows SemVer, the semantic versioning convention, with exceptions. A minor version may carry a backward-incompatible change of three kinds: one that touches static types only and leaves runtime behavior intact, one to internals that are technically public but neither intended nor documented for outside use, or one not expected to affect the vast majority of users in practice. We will therefore run the type checker on each minor upgrade and avoid depending on undocumented internals.

*Major upgrades.* All Claude API requests use an API version. With this SDK, the API version is whichever was current at the release of the installed major version, so adopting a newer API version means installing a newer major. Version 1.0.0 is the first to use `2026-10-21`. We will review a major upgrade as a possible API version change.